**An attachment missing in Claude Code with no matching deny rule**

An `@`-mention, a pasted image, a file re-read after changing on disk, or IDE context can be absent from a Claude Code conversation even if no `Read` deny rule matches it. Another cause is that the attachment comes from a path where Claude's own file reads are being refused by a setting or a flag. Two controls have this effect on attachments: having `permissions.blockReadsOutsideWorkingDirectories` turned on, and running a `--restricted` session.